# FAQ: `Usage credits required for 1M context` in Claude Code

```text
API Error: Usage credits required for 1M context · run /usage-credits to turn them on (they take effect after you restart Claude Code), or /model to switch to standard context
```

**Why does this appear when I have usage left?**
The error checks entitlement, not consumption. Your request needs the 1M-token extended context window, and your plan provides that window only through usage credits. Spare session and weekly capacity doesn't prevent it.

**How do I clear it without buying credits?**
If you explicitly selected a model with the `[1m]` suffix, run `/model` and choose one without the suffix. Should the error continue, a 1M model ID may be set in another of the places where Claude Code's model is configured.

**What if I want the 1M window?**
Where the message names `/usage-credits`, run that command. On Pro, Max, and Ultra it enables metered billing for the 1M variant. On Team and Enterprise it asks your admin for usage credits.

**Credits are on, so why is my context still the standard size?**
The session keeps the standard limit until you restart Claude Code or start a new session, whichever the message tells you. Before v2.1.268 the message omitted the restart and ended with `run /usage-credits to turn them on, or /model to switch to standard context`.

**Can I hide the 1M variants?**
Set the environment variable `CLAUDE_CODE_DISABLE_1M_CONTEXT=1` and they disappear from the model picker.

**Why does even `/compact` fail with this error?**
Before v2.1.172, the error recurred on every later request, `/compact` included. On those versions, `/clear` recovers.